**Claude knows a huge amount, so surely it can tell members of our gym app which classes still have open spots?**

It can't know that on its own. Open spots live in your booking database, which is specific to your system and outside Claude's training data. The same holds for anything fresh, such as current prices or today's weather. On the Claude API, information like this has to be fetched through a tool.

For your case, define a user-defined tool that checks availability. When a member asks about a class, Claude emits a `tool_use` block with the arguments, your application queries the database, and you return the rows in a `tool_result` block. Claude then answers from that live data. It sees only your schema and the result, never your query code.